On the Claude Agent SDK, the commerce-agents shopping agent sees a narrow tool set: one built-in tool, `Skill`, plus its own storefront tools, which the options allow-list under `permission_mode="dontAsk"`. Those storefront tools mirror the core registry, `shopping_agent.tools.registry`, descriptions and schemas included, with `load_skill` as the single omission. Execution of every call goes through `ShoppingToolExecutor`. The file that performs this registration is `shopping_tools.py` in `shopping_agent_sdk`.